**`output`, `test_case` and `score` in eval results**

`output`, `test_case` and `score` are the three keys in each result returned by the Python evaluation pipeline of the Claude Academy course "Building with the Claude API". The pipeline's `run_eval` function returns an array with one object per test case. `output` holds Claude's complete response, `test_case` holds the original test case that was processed, and `score` holds the evaluation score, which is hardcoded until grading logic is added. Printing the array as indented JSON shows its contents.

```python
import json

results = run_eval(dataset)
print(json.dumps(results, indent=2))
```